Five to ten companies make up the peer group for a comparables valuation, and every one of them needs a written rationale for its inclusion. The group can mix direct competitors with adjacent players, regional competitors and firms that share a similar business model. Claude receives this instruction, the 5-10 range together with the requirement to document each choice, in the Task 3 valuation workflow of the initiating-coverage skill, which belongs to the equity-research plugin in Anthropic's financial-services GitHub repository.